Once Claude delivers a rehearsal schedule, a theatre company's app throws the session away. When the stage manager later asks why Act II got three evenings, the app opens a new session and pastes in a summary of the old one.

That workaround is unnecessary in Claude Managed Agents (beta). The schedule was an outcome, a goal sent as `user.define_outcome` and graded against a rubric, and finishing an outcome doesn't use up the session. After a terminal result (`satisfied`, `max_iterations_reached`, `failed` or `interrupted`), the same session has two ways forward. A `user.message` continues it as a conversation, which suits the Act II question. Another `user.define_outcome` starts a fresh deliverable, such as a props checklist, and the session retains its history across chained outcomes.

The app only needs to store the session ID. Outcomes still run one at a time, so each new one waits for the previous terminal result.